Two AWS-related integrations exist in the Anthropic Java SDK, and they are packaged apart. Amazon Bedrock has its own artifact, while Claude Platform on AWS, available in beta, is served by `com.anthropic:anthropic-java-aws`. A developer who has set `ANTHROPIC_AWS_WORKSPACE_ID` and relies on the AWS default region/credential chain can call `fromEnv()`, and `builder()` is there as well. Both methods are on the class `AwsBackend`.

```kotlin
implementation("com.anthropic:anthropic-java:3.27.0")
implementation("com.anthropic:anthropic-java-aws:3.27.0")
```